The initial release of Agent Skills, a Claude Platform beta (`skills-2025-10-02`) dated October 16, 2025, offered two kinds of Skills, meaning folders of instructions, scripts, and resources that Claude loaded dynamically. Anthropic-managed Skills were prebuilt for PDF, PowerPoint (.pptx), Word (.docx), and Excel (.xlsx) files. Custom Skills were uploaded by developers through the Skills API, at the `/v1/skills` endpoints, to package domain expertise and organizational workflows. Neither kind worked unless the code execution tool was enabled.